**`operations` in the claude-for-manufacturing geometry estimate**

`operations` is a required list of objects in the geometry estimate contract of the claude-for-manufacturing plugin, and it represents the plant's proposed way to make the part. It is confirmed at Gate 3, the estimator's review, and only then derived into hours. Each operation has `op_seq`, `description`, `machine_class`, `setup_seq` (null for an operation off the machine), `features` (which feature rows it cuts), a boolean `outside_process`, `assumptions` as a list of strings, and `source_ref`.